**Naming what comes back**

Kwame is documenting an internal service that looks up his team's automated agents through the Claude API. In the column for the response type he has written "some JSON", and a reviewer asked him to name what the call really returns.

The call is Get Deployment, `GET /v1/deployments/{deployment_id}`, part of the Managed Agents beta, and it returns a `BetaManagedAgentsDeployment` object. That object represents a deployment, meaning a configured instance of an agent that is bound to an environment, credentials, initial events and an optional schedule so it can run autonomously. Kwame writes `BetaManagedAgentsDeployment` in his table and adds a shortened sample of a 200 response:

```json
{
  "id": "depl_011CZkZcDH3vPqd7xnEfwTai",
  "name": "Daily order report",
  "status": "active",
  "type": "deployment"
}
```

He notes that the sample shows only four of the object's fields.